**What fields make up a web fetch citation? I need to map them to database columns.**

For a fetched text document, Claude's web fetch tool expresses each citation as an entry of type `char_location` in the `citations` array of a text block:

```json
{
  "type": "char_location",
  "document_index": 0,
  "document_title": "Article Title",
  "start_char_index": 1234,
  "end_char_index": 1456,
  "cited_text": "Artificial intelligence is poised to revolutionize healthcare delivery..."
}
```

The pair `document_index` and `document_title` tells you which document is cited. The character positions `start_char_index` and `end_char_index` locate the passage, and `cited_text` quotes it. These entries appear only if the Messages API tool definition has `"citations": {"enabled": true}`, since web fetch leaves citations off by default.